"Score: 0.81" is the entire output of the test command for a flashcard generator built on Claude. The team's goal this quarter is to cut spending while the cards stay as good as they are, and that single line shows nothing about tokens.

Lowering cost while quality holds is a common target for the `/claude-api hillclimb` flow, which runs an eval, reads failures, changes the app and repeats. A runner that reports only an aggregate score does not capture enough for it. Each case needs its own record, and that record includes `usage`, covering input, output and cache token counts.

The flashcard runner therefore has to persist `usage` case by case, cache counts included, along with the full transcript, `model` and the grade dict from the same model call.